**The `This runner needs up to` startup line**

`This runner needs up to 80s` is the line a Claude Code self-hosted runner logs at startup with default settings. The number is how long the runner can need after `SIGTERM` to shut its sessions down cleanly. Use it to set the stop timeout, which is how long your process supervisor waits after `SIGTERM` before it kills the runner: the timeout should be at least the logged time. Each runner, a process executing cloud sessions in your network, logs its own value. Self-hosted environments are in public beta for Team and Enterprise plans.